# Reference: defaults and off switches in Claude Desktop v20.3155.1 (3P)

Four features that v20.3155.1 (2026-12-24) added for third-party (3P) deployments differ in how they start out and how they are turned off.

**Camera and microphone in live artifacts.** A live artifact is a web page that Claude saves. Device access starts off. Setting `artifactsDeviceAccessEnabled` to `true` lets such a page ask each person for the camera or microphone, then save the capture or send it to Claude. Windows needs an app restart before the camera works.

**Videos in artifacts.** Slide decks and other artifacts can show videos from YouTube, Vimeo, Loom, and Google Drive, loaded directly from those sites. The off switch is `artifactsEmbeddedVideosEnabled` set to `false`. HIPAA and `disableNonessentialServices` each turn the videos off, and Claude for Government has them off by default.

**Memory in chats outside projects.** It arrived for new and earlier chats alike, except in Claude for Government. There are switches at three levels: a new chat's + menu, a person's Settings, and, for everyone, the Memory switch in Setup or `mcp__memory` in `disabledBuiltinTools`. The organization-wide options cover memory outside Code.

**Good response and Bad response buttons.** They appeared under replies in the Claude tab where `otlpEndpoint` is set. `otlpContentCapture` doesn't hold back ratings or typed comments; both reach the organization's collector. The only switch named for this version was `otlpDesktopLogLevel` set to `off`, and it ends export of the app's events along with the buttons.